**Is leaving transaction mode permanent, and how do I confirm it worked?**

*Newbie here. I just moved our self-hosted Claude Managed Agents servers off PgBouncer transaction mode for the 0.20.0 upgrade. How can I tell everything's fine? And are we stuck this way forever?*

To check, let any restart finish and then start a session. That test applies whether you chose a direct database connection or PgBouncer's session mode.

The change doesn't have to be permanent. You can return to transaction mode under two conditions: you're sure that you'll keep release 0.20.0, and PgBouncer is version 1.26 or later. On an older PgBouncer in transaction mode, 0.20.0 can end agents' sessions permanently. The old release can stall behind PgBouncer 1.26 or later, so wait until you've ruled out a rollback.